A linked cloud account on Claude Platform, which is a cloud account that your organization has proved it administers, is not an approval. Each Anthropic program still requires its own approval, and some programs have access levels that you turn on for each account. Programs that your organization is already approved for can apply once the account is linked, so link only the accounts that should have them.